Field surveyors at a construction company attach site photos from their phones, while office staff use Claude Desktop. The developer of the company's screening server wonders whether it will hear about uploads that don't come from a browser.

File checks, an Inference hooks beta for Claude Enterprise organizations, send upload details to the organization's AI security server, and coverage includes Claude Desktop and the mobile apps. Covered uploads include:

- Files a member attaches in a chat, including a chat in the unified Claude experience
- Files a member attaches in a project
- Files attached from a connector that are stored as files, such as images

A plain text or code file that the app reads itself is an exception, and the new version of projects isn't checked or isn't always checked. Other upload types that aren't listed as covered might not be checked, so the developer shouldn't assume coverage for them.